**Q: Weird one: our check for plugin scan results equal to "credential-exposure" quietly stopped firing. No exceptions, nothing in the logs. We use the Java SDK. Ideas?**

The value's spelling changed. As part of the plugins change in Anthropic Java SDK 3.22.0 (2026-12-14), `content_scan.reason` became an enum, and its values switched from kebab-case (hyphens) to snake_case (underscores). `credential-exposure` became `credential_exposure`.

Code that compares the old strings stops matching and raises no error, which fits the silence you're seeing. Search your codebase for every comparison against `content_scan.reason`, not only this one, and update each hyphenated value to its underscore form.